**The Who can use it row**

**Who can use it** is the row from which an Owner on a Team or Enterprise plan shares one of their personal Claude Code cloud environments with the organization. To reach it, open the environment for editing in the environment selector; any of the Owner's own environments other than **Default** qualifies. The environment keeps its ID, so sessions and scheduled tasks that already use it aren't affected. Every member can then see it and start sessions in it.